Finding out which data sources an account can reach, and how a model's tables and fields join, is something a Sisense user can do from inside Claude. The discovery covers the sources available to that user's own account, and the inspection shows a model's structure. Both abilities come from Sisense MCP, the connector linking Claude to an organization's Sisense analytics.